Evaluating a Maryland parcel can mean checking its property records, its place-based program overlays (Opportunity Zone, Enterprise Zone, Sustainable Community, and more), and data on environmental cleanup sites, historic register listings, conservation easements, green infrastructure, and Baltimore City Vacant Building Notices. Hundreds of federal, state, and local datasets, including these, feed a single parcel-level evaluation. Maryland Community Compass calls this feature Site Feasibility.